Jun staffs the help desk at a shipping insurer. Two tickets arrive with screenshots of sign-in from Claude in Excel, each showing a different web address and a long string of characters. Jun wants to know if one of them is bogus.

Both can be legitimate, because the Claude for Microsoft 365 add-ins use two callback addresses. Google sign-in for Vertex AI redirects to `pivot.claude.ai/auth/callback`. Authorization of an MCP (Model Context Protocol) connector has a dedicated redirect, `pivot.claude.ai/auth/gateway-callback`. Both flows use the OAuth 2.0 authorization-code grant.

In each case the URL contains two query parameters. `code` is a one-time authorization code and is not an access token. `state` is a random value that the add-in generated before sign-in started. Jun can tell which flow a user was in from the path: `/auth/gateway-callback` points to a connector authorization.